A nonprofit's grants officer can't get Claude to find last year's budget discussion, which took place in a private Slack channel. She also notices that search does nothing in the channel she shares with a volunteer who is a Slack guest. She asks an Owner to widen the search setting.

Changing it would fix neither problem. Claude Tag's **Channels Claude can search** setting offers **All public channels** and **Only channels Claude is in**, and neither value adds private channels to workspace search. In a channel that includes a guest, workspace search is unavailable whichever value applies, even when the guest setting is **Full access**. The reason is that results could include content guests can't see in Slack.

To search public channels, she asks Claude from a channel without guests. The private discussion stays outside workspace search.